`./workshop breakout <name>` is the command that runs a breakout in the anthropics/agent-sdk-workshop repository, Anthropic's Agent SDK workshop. A breakout is an agent folder under `02-breakouts/`, and the name passed to the command matches the name of that folder. For a breakout stored in `02-breakouts/my-agent`, the call is:

```bash
./workshop breakout my-agent
```